**Q: When my Zoom App loads in a meeting, how can I tell whether the person is a guest, a regular Zoom user, or someone who already approved the app? I'd like to show each of them something different.**

Call `await zoomSdk.getUserContext()` and check `user.status`. The Guest Mode example in the Zoom plugin from Anthropic's knowledge-work-plugins repository shows the full app for `'authorized'`, a limited app plus an authorize button for `'authenticated'`, and a guest view plus an authorize button for any other value:

```javascript
const user = await zoomSdk.getUserContext();

if (user.status === 'authorized') {
  showFullApp();
} else if (user.status === 'authenticated') {
  showLimitedApp();
  showAuthorizeButton();
} else {
  showGuestView();
  showAuthorizeButton();
}
```

The `show...` functions are the app's own UI helpers. The example calls `zoomSdk.config` before running this check.